**Comparison: the merchant agent's Agent SDK runtime against its Messages API runtime**

Anthropic's anthropics/commerce-agents repository offers its merchant agent on several runtimes. The Claude Agent SDK version, package `merchant_agent_sdk`, shares its static prompt, skills, tool contracts and executor with `runtime-messages-api`, but the SDK runs the loop, caching and skill loading. According to the package README, it suits a host that consumes a finished turn and builds on the SDK's loop. The README lists these differences from the Messages API runtime.

| Area | Behavior in `merchant_agent_sdk` |
|---|---|
| UI | Presentation payloads, including a staged change's preview card, are returned in `result.ui` after the turn. |
| Staged changes | The host reads them from `toolset.pending_host_approvals()` rather than a stream event. |
| Store context | There is no Merchant context block. Context comes in tool results (`get_business_snapshot`, `recall_memories`), and one tool description is adapted to say so. |
| Grounding | For what the README calls earlier models, `run_turn` performs the reads the grounding rules call for and appends the results to the message. If a change request ends with nothing staged, it sends the staging reminder as a second pass. |
| Turn close | On an earlier model, a post-tool-batch hook ends the turn on its chips. On an older CLI, the model writes a closing line instead. |
| Analysis | With `enable_analysis` on, `run-analysis` is a subagent working over the read tools in its own context, and the config's analysis budgets do not apply to it. |
| Not applied | Memory extraction is left to a call to `toolset.memory`, and `thinking_mode` is replaced by effort passed as `options.effort`. |
| Input | `make_options` blocks any `CLAUDE.md` above the working directory, sets `verbatim_prompts` and turns file mentions off, so user text reaches the model unchanged. |